Step 3 of the `aia-generation` skill in Anthropic's claude-for-legal repository is regulatory classification, and it opens with a "footprint freshness" pre-check. The footprint is the list of regimes under `## Regulatory footprint` in the practice profile, set at cold-start, the plugin's first-run interview. Claude compares the use case's affected population and decision type against that list. If the use case adds one that the footprint does not contemplate, such as children, EU data subjects, hiring or creditworthiness, Claude re-derives the applicable regimes from the company's operating jurisdictions and the decision type. It does not iterate over the stale list.